**Q: Best way to stop parallel Claude Code instances from overwriting each other's edits?**

Give every instance a separate workspace. The pattern has three parts:

1. Each Claude Code instance gets its own copy of your project.
2. It makes its changes in isolation, inside that copy.
3. The finished changes are merged back into your main project.

This matters because the instances can't see what the others are doing, so in a shared folder they may change the same files at once and leave conflicting or invalid code. With separate copies, an instance working on "Add logging" and one working on "Define a resource" never edit the same copy of a file. Git worktrees, which place full project copies in separate directories, suit this workflow well.